# Decision guide: which plugin designs wait for a reviewer in the Claude plugin directory

Some designs send a plugin to a reviewer even when it meets every other check of the Claude plugin directory. Compare them before choosing how the plugin gets its code.

**Running a registry package through a launcher.** A launcher is a command such as `npx` or `uv run` that downloads a package and runs it. An organization with Verified status can run npm or PyPI packages. An exact pin, or `uv run` with `--locked` or `--frozen`, still leads to a hold titled **Runs a pinned npx or uvx package**, since the package's dependencies are resolved at install time.

**Committing a lockfile.** When the plugin folder's root has `package.json` next to `package-lock.json`, `npm-shrinkwrap.json`, `bun.lock`, or `bun.lockb`, Claude Code installs the locked packages as the user installs the plugin. That is held as **Dependencies install from a lockfile**.

**Bundling the package's code.** The launcher or install finding goes away, but a hold remains possible. Validation and the scan treat the bundle like any other file, so one that isn't under 256 KiB is held. Only images and fonts are outside that limit.

**Running your own program.** The validator can follow plain shell scripts only. A hook, an MCP or LSP server command, or a `` !`…` `` line in a skill or command triggers **Scripts the validator couldn’t follow** when it runs a non-shell plugin file, hands an interpreter a whole directory, or runs a shell script that runs another file. A script that `SKILL.md` merely tells Claude to run is exempt from this check.

To avoid that last hold, put hook or server logic in shell scripts and write every path as `${CLAUDE_PLUGIN_ROOT}/<file>`, using the variable that Claude Code sets to the plugin's installation directory.